A developer building a landing page generator for independent coffee roasters notices that every site comes out looking alike. The pages work, but customers say they look machine-made. The generator calls Claude Opus 4.6, and its system prompt covers only the required page content and the framework.

The missing piece is design direction. Claude Opus 4.5 and Claude Opus 4.6 can build complex, real-world web applications, and their frontend design is strong. Left without guidance, though, models can fall back on generic patterns, which produces the look that users call the "AI slop" aesthetic.

The fix is in the prompt. Anthropic's prompting best practices supply a system prompt snippet, wrapped in `<frontend_aesthetics>` tags, that steers the model toward distinctive, creative front ends. The developer adds it to the generator's system prompt alongside the existing instructions about page content and framework.